After a wine-cellar inventory app was ported to Claude Models on Google Cloud (Google managed), its ordinary-speed calls began failing with 400 errors. The shared client setup still attached a beta flag that had been added earlier for quicker replies.

That flag is `fast-mode-2026-02-01`, and on this platform it should be removed. Fast mode works there without it, and a standard-speed request that carries it is rejected with a 400 error.

The beta also breaks recovery from refusals, the cases where Claude declines a request. With client-side fallback, the SDK's refusal fallback middleware retries on another model, and that retry would send the same beta again. A retry meant to run at standard speed would then get the 400 error. Hand-written retry code falls under the same advice: on Claude Models on Google Cloud (Google managed), don't send `fast-mode-2026-02-01`.